# How to get a morning brief with `/brief daily`

The legal plugin in Anthropic's anthropics/knowledge-work-plugins repository includes a `/brief` skill. Its daily mode summarizes everything a legal team member needs to know to start the day.

**1. Know which tools are connected.** The daily brief checks five kinds of source for legal-relevant items: email, calendar, chat, CLM (contract lifecycle management) and CRM (customer relationship management). Each is checked only if it is connected.

**2. Run the command.**

```
/brief daily
```

**3. Expect a defined email scan.** With email connected, the skill tells Claude to look for new contract or review requests, compliance questions or reports, and counterparty responses on active negotiations. It also lists flagged or urgent items from the legal team inbox, external counsel communications, and regulatory or legal update newsletters.

**4. Expect a calendar check.** With a calendar connected, Claude is told to find today's meetings that need legal prep, such as board meetings, deal reviews and vendor calls. The check also covers recurring legal team syncs and this week's deadlines: contract expirations, filing deadlines and response deadlines.

**5. Read the result.** The Daily Legal Brief template has seven headings, in this order:

- Urgent / Action Required, sorted by urgency
- Contract Pipeline, divided into Awaiting Your Review, Pending Counterparty Response and Approaching Deadlines
- New Requests, meaning those received since the last brief
- Calendar Today
- Team Activity
- This Week's Deadlines
- Sources Not Available

**6. Check the last heading.** Sources Not Available names anything that was not connected or returned errors. The brief is not legal advice and should be reviewed by qualified legal professionals before it is relied upon.